**When `"merge"` doesn't remove a sandbox warning on an SSH host**

An admin who sets `parentSettingsBehavior` to `"merge"` in a host's Claude Code managed settings can still see the `overridden` sandbox warning in Claude Desktop's Code sessions over SSH. If `sshHostSandboxUnavailable` is `refuse` and the warning comes from commands that Claude Code exempts from the sandbox, merging has no effect on it. What works is removing the exemptions themselves, both from the Claude Code managed settings that apply on the host and from `~/.claude/settings.json` in the SSH user's home there. The entries to look for are under `sandbox.excludedCommands`.